"Summarize the open issues assigned to me" is a request that depends on an issue tracker, and "What's on my calendar tomorrow afternoon?" depends on a calendar. Sending a message of this kind is how a Claude user puts a linked service to work. The condition is that the matching connector, Claude's link to that outside service, has its toggle turned on in the chat, which is checked under **+** in the message box.